**Q: Claude Code artifacts: CLI only? And does everyone who views one need Claude Code installed?**

Neither. As announced on June 18, 2026, Claude Code artifacts, the live web pages built from a session's full context, were available from both the Claude Code CLI and the desktop app. The pages themselves open in any browser, so viewing one happens there and not in the terminal. The account requirement at announcement was that artifacts were in beta for Team and Enterprise organizations. Each artifact is also private to its author by default.